Whether Claude follows the on-chain flow or the exchange flow when adding accounts to Tres Finance depends on one opening question. The user picks a single option through `ask_user_input_v0`: on-chain wallets such as Ethereum, Solana or Bitcoin, or exchange accounts such as Binance, Coinbase or Kraken. The first answer sends Claude to Step OC-1, where the on-chain flow starts; the second sends it to Step EX-1, the start of the exchange flow. This branch point is Step 0 of the tres-wallets-upload skill in the TRES Finance plugin for Claude Code.